Ten minutes after saving her bucket and key settings, a developer at a meeting-notes company sees that they aren't active and suspects a mistake. Her product serves Claude to business customers from Google Cloud.

For Enterprise Frontier Safeguards (EFS), the beta feature (Preview on Google Cloud) that stores retained prompts and responses in the platform's bucket, Anthropic checks each saved bucket and key. This usually takes about half an hour. While signed in with admin access, she retrieves the data controls with the Python SDK, passing the number of the project that calls Claude:

```python
project_number = "123456789012"

client = anthropic.Anthropic()

controls = client.beta.organization.providers.google.projects.data_controls.retrieve(
    project_number
)

print(controls)
```

She repeats the call until every bucket and key has the status `active`. If a check fails, she fixes what the response names and saves the settings again with `data_controls.update`. Turning on EFS follows once storage is active.